**We've cached and trimmed everything we can. What's left, and does it have to be one setting for the whole app?**

What remains on the Claude Platform are the tradeoff levers, which exchange cost for intelligence: model choice, effort, output caps and session budgets, an elapsed-time clock shown to the model, and multimodel architectures. Caching and trimming moved you toward the cost-to-intelligence frontier at the same quality, while these levers move you along it, so check quality as you change them. One global setting isn't required. You choose the model, the effort level, and the architecture for each request, so a simple classification call and a difficult debugging call in the same app can sit at different points.